**Q: I've run plenty of deals, and my view is that Luminance and Kira are great at locating clauses but weak at telling you whether those clauses matter. Does Anthropic's corporate-legal plugin take the same line?**

Yes. The ai-tool-handoff skill in the corporate-legal plugin, part of the claude-for-legal repository, says: "Luminance and Kira are good at one thing: reading 500 contracts and finding every change-of-control clause." It goes on to say they are less good at judgment, and its example is deciding whether a particular change-of-control provision is actually triggered by the deal structure at hand. That assessment is the skill's own, and it shapes the workflow: bulk extraction goes to the tool, and the skill runs quality checks and a judgment layer on what comes back.